The Elixir LS plugin integrates the ElixirLS language server with Claude Code, and its Claude marketplace listing names three benefits. According to the listing, the plugin means "more accurate code suggestions, better error detection, and richer understanding of your Elixir and Phoenix codebases." The listing presents these as the result of Claude Code having access to ElixirLS diagnostics, code navigation and language-aware analysis.